**Q: What's `--post` for on `/code-review`? Does it push findings to my PR for any review?**

It has a narrower job than that. In Claude Code, `--post` applies to an `ultra` review, the deeper cloud review called ultrareview, when the target is a `github.com` pull request. It preselects the option in the launch dialog to post the finished findings to the PR:

```text
/code-review ultra --post 1234
```

The findings go up as a comment from your GitHub account. The flag requires Claude Code v2.1.227 or later, and ultrareview requires authentication with a claude.ai account, among other requirements. A different flag, `--comment`, posts findings on a GitHub pull request as inline comments.